# Comparison: a Claude Messages API call with and without `thread`

Both kinds of call go to the same endpoint, `/v1/messages`. The `thread` parameter selects message threads, a beta feature in which the API keeps the conversation for a short time between turns.

| | Without `thread` | With `thread` |
| --- | --- | --- |
| Upload on later turns | The whole conversation again | New messages plus the previous response `id` |
| `system` and `tools` on later turns | Sent again | Left out; the thread keeps the values from the create request |
| Message threads beta header | Not involved | `message-threads-2026-08-12` is required |
| Validation and tokenizing | All of the conversation, every turn | Mostly the new turn |
| Pricing and rate limits | Standard | Unchanged by threads |

A continue request in the right-hand column carries this field:

```json
"thread": {"type": "continue", "previous_message_id": "<previous id>"}
```

## Where the data terms differ

The data handling terms for message threads attach to the right-hand column: their applicable endpoint is `/v1/messages` with `thread`. Under those terms the feature is eligible for neither zero data retention (ZDR) nor HIPAA. The thread's contents stay in memory, never reach durable storage, and are deleted within 1 hour of the thread's last use. That short window still does not qualify the feature for ZDR.

## Mixing threads with other features

The ineligibility belongs to message threads alone. A developer who sends some requests with `thread` can go on using other ZDR eligible features, and that use is not affected.